**Q: I switched the Anthropic TypeScript SDK to debug logging expecting to see every byte on the wire, but my streamed responses have no body in the logs. Is something broken?**

Nothing is broken. At the `'debug'` level, the SDK logs HTTP requests and responses with their headers and most bodies, but not all bodies. It leaves out three kinds:

- the bodies of file uploads and downloads
- the bodies of streamed responses, apart from an event that the SDK can't parse
- the bodies of error responses that the SDK retries

Your streams fall into the second group, so streamed content shows up only when an event can't be parsed. Debug logging is enabled with `new Anthropic({ logLevel: "debug" })` or the `ANTHROPIC_LOG` environment variable.